An embeddable Zoom meeting on the web, called Component View, comes with a promise-based API through `ZoomMtgEmbedded`, installed from npm as `@zoom/meetingsdk`. A full-page meeting, called Client View, uses callbacks through the global `ZoomMtg`, loaded from the CDN file `zoom-meeting-{ver}.min.js`. The Zoom plugin's `build-zoom-meeting-sdk-app` skill, in Anthropic's knowledge-work-plugins repository, flags this as a critical note: the CDN and npm distributions of the Zoom Meeting SDK have different APIs.